**Q: How much smaller does advisor output actually get with a cap, and does accuracy suffer?**

Anthropic measured this for the advisor tool (beta on the Messages API, type `advisor_20260301`) on a hard reasoning benchmark. Setting `max_tokens: 2048` on the tool definition reduced the advisor model's mean output roughly 7x compared with no cap, down to about 630 to 840 tokens, with near-zero truncation and no detectable loss of quality. That makes 2048 the recommended starting point.

The minimum, 1024, cut output roughly 10x, to about 370 to 480 tokens, but truncated around 10 percent of calls. Each configuration had n = 40, and accuracy differences among all of them were within noise at that sample size. Validate the cap on your own workload before settling on it.